Before picking a way to run her back-office assistant, a developer at an eyewear retailer wants to know where a manager will sign off on a discount. Her own prototype just scans the chat for the word "confirm."

That shortcut has no place in the merchant agent of Claude for commerce, an open-source blueprint to fork and adapt. The agent's proposed writes are staged changes, and one applies only after a person approves it outside the conversation. Typing an approval in chat approves nothing.

The approval step depends on the runtime:

| Path | How a person approves |
| --- | --- |
| Messages API | A button in the merchant portal |
| Claude Agent SDK | A confirmation prompt in the Agent SDK console |
| Claude Managed Agents | An always-ask permission policy on the apply tool |